Claude Sonnet 5.6 (`claude-sonnet-5-6`) and Claude Opus 5.6 (`claude-opus-5-6`) share a timing trait when a Claude API request streams thinking with `display` set to `"summarized"` in the `thinking` parameter. Neither model sends the summary of its thinking while it is still reasoning. The summary arrives once the reasoning has ended, so code that prints it does so only after a pause. An application that wants to show status during that pause can use thinking titles.